An edit to a Claude-powered app seems to lift the eval score, but the unedited baseline already jumps around between repeated runs. In that situation the hillclimb has no way to tell a real gain from chance, and pursuing such gains amounts to following noise. Running more repetitions or switching to a steadier slice of cases addresses the underlying problem, which is high run-to-run variance in the baseline's per-rep scores.